**Decoupling the brain from the hands in Claude Managed Agents**

An agent harness is the machinery around a model that runs the loop of calling the model, executing tools and returning results. Having one does not settle deployment. Anthropic's Applied AI team names six challenges that remain in production: hosting and scaling, session management, filesystem management, execution isolation, credentials, and observability.

The team traces several such hurdles to one common architectural choice, which is running the harness inside the same container as the filesystem it works on. Three costs follow. Claude cannot begin thinking until the container has spun up, so there is a startup cost. The agent and the code it executes sit right next to credentials. Finally, the run's life is tied to the container's: when the container dies, the run dies with it.

Claude Managed Agents takes a different arrangement, which Anthropic describes as decoupling "the brain from the hands." It has three parts:

- **The harness**, which calls Claude.
- **The sandbox**, where code executes, running separately from the harness.
- **The session**, an append-only log of every model call, tool call and result, which connects the other two.

The consequences line up with the three costs of the single-container design. Claude can start reasoning before any container exists. The sandbox stays far away from the user's credentials. And a whole run can be reconstructed from its session at any point, which bears on the observability question of whether every step can be recovered after an agent works autonomously for an hour and does something surprising.